Taking over an engagement from a colleague, a junior lawyer asks where she can read the basics: who the client is, when the file was opened and how sensitive it is. In the matter-workspace skill of the commercial-legal plugin (anthropics/claude-for-legal), each matter has a file named `matter.md`, written from a template after the intake interview. Near the top it holds four fields:

```markdown
**Slug:** [slug]
**Opened:** [YYYY-MM-DD]
**Status:** active
**Confidentiality:** [standard / heightened / clean-team]
```

The slug is the matter's short name, and confidentiality takes one of the three levels shown. Six sections come below the fields: Parties, which names the client and the counterparty or counterparties; Matter type; Key facts; Matter-specific overrides; Related matters; and Notes on confidentiality. She finds the file at `matters/<slug>/matter.md`.